An architecture firm's token script always opens a browser window for sign-in and has no quiet mode. Designers complain that the window appears in the middle of a conversation, and Rosa, the administrator, can't rewrite the script soon.

Claude Desktop on 3P has a key for this. The script is a credential helper, the executable in `inferenceCredentialHelper` that prints an inference token, and by default the app re-runs it when a running session's credential is rejected. For a helper that can't run safely outside the `interactive` context (the `CLAUDE_HELPER_CONTEXT` value meaning the user started a session and is present), Rosa sets:

```json
{
  "inferenceCredentialHelperSilentRefreshEnabled": false
}
```

Claude Desktop then holds on to the cached credential until the next session starts, and users see an expiry prompt rather than a mid-session run of the helper.